**C# SDK for Claude: which exception goes with which HTTP status?**

These classes live in the `Anthropic.Exceptions` namespace:

| Status | Exception |
| --- | --- |
| 400 | `AnthropicBadRequestException` |
| 401 | `AnthropicUnauthorizedException` |
| 403 | `AnthropicForbiddenException` |
| 404 | `AnthropicNotFoundException` |
| 409 | `AnthropicConflictException` |
| 413 | `AnthropicContentTooLargeException` |
| 422 | `AnthropicUnprocessableEntityException` |
| 429 | `AnthropicRateLimitException` |
| 504 | `AnthropicGatewayTimeoutException` |
| 529 | `AnthropicOverloadedException` |
| Every 4xx | `Anthropic4xxException` |
| Every 5xx | `Anthropic5xxException` |

Some statuses have no class of their own, and 402 is one. For that case, catch `Anthropic4xxException` and compare its `StatusCode`. Order your `catch` blocks from narrow to broad, because a class also catches its subclasses.